**Reviewing versus enforcing with Bash change lists**

Picking out files to review after a Bash command is a suitable job for Claude Code's recorded change list; enforcing a policy is not. The list may omit a real change, may pick up a file modified concurrently by a different process, and may end early at a size limit. It is also a best-effort public beta whose field shape could be different later. These cautions apply to `tool_response.bashEditDiff`, which `PostToolUse` hooks receive in Claude Code v2.1.269 or later.